**Adding the bash tool to a Messages API request**

The bash tool is an Anthropic-provided tool for the Claude Messages API that lets Claude request shell commands, which your application then runs. It goes into the `tools` array as a single entry whose `type` is the current version, `bash_20250124`. With the Anthropic Python SDK:

```python
client = anthropic.Anthropic()

response = client.messages.create(
    model="claude-opus-5-6",
    max_tokens=1024,
    tools=[{"type": "bash_20250124", "name": "bash"}],
    messages=[
        {"role": "user", "content": "Show the files in the project folder."}
    ],
)
```

Once that entry is present, Claude can reply with a `tool_use` block naming a command.